To give Claude web search, web research and the ability to scrape public web pages, one option in the Claude marketplace is the plugin called Parallel Search. The listing sits at claude.com/marketplace/plugins/parallel-search and names those three functions in its opening description. From that page the plugin can be added to Claude.